**Worked example: asking an agent to phone you with CallMeMCP Phone**

Suppose you give an agent a task and want to step away from your screen. CallMeMCP Phone, a plugin in the Claude marketplace, is described in its listing as letting the agent call or text your iPhone or Android phone.

*What has to be in place.* The plugin needs the /call-me app from callmemcp.com. It contains no code itself and works through an MCP hosted at callmemcp.com. Its marketplace page carries an "Add to Claude" link.

*What you say.* The plugin's callmemcp component is described as calling or texting your own phone when you ask for it. The listing gives three sample requests:

- "call me" is a direct request for a call.
- "text me when it's done" asks for a message once the work is finished.
- "ring me if you get stuck" asks for a call on the condition that the agent cannot proceed.

*Which parts are involved.* Two items come with the plugin. The one spelled Callmemcp connects to callmemcp.com. The one spelled callmemcp, in lower case, uses the callmemcp MCP tools to place the call or send the text through CallMeMCP.

*What comes back.* If you said "ring me if you get stuck" and the agent then calls, you answer by speaking. According to the listing, the agent gets that spoken answer back as text.